After sending a PDF to Claude through the Messages API, a developer usually wants the answer and the number of tokens spent. One sample request to `claude-opus-5-6` consumed 45000 tokens of input and 300 of output, reported like this:

```json
"usage": {
  "input_tokens": 45000,
  "output_tokens": 300
}
```

Those counts live in the response's `usage` object. The written analysis of the PDF comes back separately, as blocks of type `text` inside the `content` array.